**Q: We run a small shop and only need to tell customers that an order is confirmed or that a delivery is on its way. I think Infobip Message in Claude is meant for exactly that kind of thing, right?**

Yes. The Claude Marketplace listing for Infobip Message says it is built for straightforward notification and alerting use cases, and order confirmations and delivery updates are two of the examples it names. The other two are appointment reminders and one-off customer notices. The listing describes the intended situation as one "where you want simple, reliable delivery without managing channel-specific logic." The channels in question are SMS, RCS, MMS, and Viber, and the messages are sent through Infobip.